# Review: plugin commands in a Claude Code onboarding guide

A teammate proposed these lines for new hires. They set up marketplaces, the catalogs Claude Code installs plugins from. Lines starting with `/` are typed in a Claude Code session, and the others run in the shell.

```text
1  claude plugin marketplace add gitlab.example.com/group/project
2  /plugin install <plugin>@claudeai-team-tools
3  /plugin install ./local-marketplace
4  /plugin install <plugin>@claude-plugins-official
```

**Line 1.** Claude Code refuses this with `'<source>' is not a valid GitHub owner/repo shorthand`. The `owner/repo` shorthand is for GitHub alone and follows GitHub's naming rules, so a hostname or an extra path segment fails, and even `github.com/owner/repo` is refused. A repository on any host needs its full clone URL. A hosted `marketplace.json` would need its `https://` URL, and a local checkout would need `./path` or an absolute path.

**Line 2.** Nothing adds this marketplace first, so a new hire sees `Marketplace "<name>" not found`. The `claudeai-` prefix means it is hosted on claude.ai and is added by name from the shell. Insert this before the install:

```shell
claude plugin marketplace add --claudeai claudeai-team-tools
```

**Line 3.** If a path given directly to `/plugin install` produces `Marketplace "<name>" not found`, the remedy is to name the plugin and pass the path with `--marketplace`. In the shell:

```shell
claude plugin install <plugin> --marketplace ./local-marketplace
```

**Line 4.** The command is correct, but it needs a fallback note. On a machine where the official marketplace isn't registered yet, it reports `Marketplace "claude-plugins-official" not found`. Tell readers to run `/plugin marketplace add anthropics/claude-plugins-official` and then retry the install.